**We were told some features are off because of Zero Data Retention, yet one of them still shows up in my Claude Code terminal at startup. So it's allowed after all, right?**

Seeing it listed doesn't mean it works. For a Claude Code organization on Claude for Enterprise with Zero Data Retention (ZDR), disabled features such as Remote Control or feedback submission are blocked in the backend, no matter what the client displays. A disabled feature can still appear in the terminal during startup. If you try to use it, Claude Code returns an error saying that your organization's policies do not allow that action.